# Structured outputs on Claude Platform: scope and availability

Structured outputs constrain what Claude returns to the shape of a JSON Schema. The feature takes two forms. JSON outputs apply a schema to Claude's response, and strict tool use applies one to a tool's input when the tool has `strict: true`. Both forms run through the same grammar pipeline and accept standard JSON Schema with one shared set of limitations. Some rules and limits differ on Claude 5.5 and earlier models.

## Platforms

The feature is stable on each of these platforms:

* Claude API
* Amazon Bedrock, including bedrock-runtime
* Claude Platform on AWS
* Claude Models on Google Cloud, both Anthropic managed and Google managed
* Microsoft Foundry

## Models

| Family | Supported model IDs |
|---|---|
| Fable | claude-fable-5-2, claude-fable-5-1, claude-fable-5 |
| Mythos | claude-mythos-5-2, claude-mythos-5-1, claude-mythos-5, claude-mythos-preview |
| Opus | claude-opus-5-6, claude-opus-5-5, claude-opus-5, claude-opus-4-8, claude-opus-4-7, claude-opus-4-6, claude-opus-4-5-20251101 |
| Sonnet | claude-sonnet-5-6, claude-sonnet-5-5, claude-sonnet-5, claude-sonnet-4-6 |
| Haiku | claude-haiku-5-5, claude-haiku-4-5-20251001 |

## Data retention

Eligibility for zero data retention (ZDR) is qualified rather than unconditional. Prompts and Claude's outputs are not stored. The JSON schema is the one item that is cached, and it stays cached for up to 24 hours since its last use. Strict tool use falls under the same terms because it shares the grammar pipeline. Restrictions apply to Covered Models.